A portfolio manager named Helen is tired of receiving research in fragments, with industry background in one email, a rivals summary in another and a table of peers somewhere else. She asks her analyst for one document on a theme she is considering.

The `market-researcher` component of the Market Researcher plugin, listed in the Claude marketplace, produces that kind of single deliverable. It does sector or thematic market research and packages it as a research note. The note has four parts: an industry overview, a competitive landscape, a trading-comps spread of the peer set (the comparable companies laid out side by side) and a thematic ideas shortlist. Because the component covers themes as well as sectors, Helen's analyst can use it for her theme.